**`Notes.ReadWrite` and `Notes.ReadWrite.All`**

`Notes.ReadWrite` and `Notes.ReadWrite.All` are the OneNote write scopes of the local Microsoft 365 connector in Claude Desktop. Both let Claude create, update, and delete OneNote pages, and they differ in where. `Notes.ReadWrite` applies to the user's own notebooks. `Notes.ReadWrite.All` applies to the notebooks of a team, a SharePoint site, or another user. Either scope requires Claude Desktop 19.9903.0 or later and admin consent in Microsoft Entra before it is listed in `scope`.